During code review for a climbing-gym membership app, someone flags a line as a bug: one container points at `localhost:8080`, yet port 8080 belongs to a different container. He proposes deleting the odd networking line beneath it as well.

Both lines are intended. They come from the quickstart for MCP tunnels, the Claude Platform research preview that connects Claude to private MCP servers. The tunnel stack has two containers, the proxy and cloudflared, and the second is defined this way:

```yaml
cloudflared:
  image: cloudflare/cloudflared@sha256:0e56c13c7058fcef9c4f0e7d83372f82330548dbf8f8b366f3d8b506526d93b2
  command: tunnel --no-autoupdate run --url http://localhost:8080
  environment:
    - TUNNEL_TOKEN
  network_mode: "service:mcp-proxy"
  restart: unless-stopped
```

Setting `network_mode: "service:mcp-proxy"` is what lets `localhost:8080` reach the proxy, so it stays. `TUNNEL_TOKEN` has no value in the file because it is taken from the environment. The developer exports the Token copied from the tunnel's Connection section in the Claude Console.